# Decision guide: does the data handling of Claude Managed Agents fit your project?

Claude Managed Agents is a beta feature that runs an agent in sessions. Each session uses a sandbox defined by an environment, which is either a `type: cloud` environment or a self-hosted one that runs on your own infrastructure. The questions below check its data handling status against requirements that your project already has.

**Must the workload be covered by zero data retention (ZDR)?** Managed Agents isn't eligible for ZDR, and that includes cloud sandboxes. One case is excepted: self-hosted Managed Agents under Legacy ZDR. Both parts of that exception count, so a cloud environment doesn't qualify, and self-hosting is only excepted under Legacy ZDR.

**Must the workload be HIPAA eligible?** Then Managed Agents doesn't fit. It is not eligible for HIPAA, and that status covers every Managed Agents sub-feature, cloud environments among them. The self-hosted exception concerns ZDR alone and doesn't change the HIPAA answer.

**Do you expect conversation records to vanish when the work is finished?** They stay. A session is a stateful resource, and its transcript persists until you delete it, so removal is a step that your application or team has to plan.

**Which API calls does this status cover?** It applies to three endpoints:

- `/v1/agents`
- `/v1/sessions`
- `/v1/environments`

If your project has neither a ZDR nor a HIPAA requirement, those two eligibility limits don't rule out cloud environments, and the remaining data handling question is when you will delete session transcripts.